**Q: Our launch comes with a big marketing push, and one of the legal issues probably needs a closer look. My understanding is that launch-review passes those on to other skills. Correct?**

Yes. The last step of the launch-review skill in the product-legal plugin, part of Anthropic's claude-for-legal repository, is a hand-off, and it names two other skills. When a launch has substantial marketing, the work goes to the marketing-claims-review skill. When a finding needs depth, it goes to the feature-risk-assessment skill. Both hand-offs are conditional. The marketing plan, if there is one, is among the inputs that launch-review gathers, and it is handed off only if it is substantial. A launch like yours could meet both conditions.